**We're renaming IAM roles. Will swapping the role ARN on our `anthropic_beta_bedrock_agent` be a simple update?**

It won't. The `execution_identity` argument of the Anthropic Terraform provider's `anthropic_beta_bedrock_agent` resource holds the IAM role that sessions of the Amazon Bedrock agent can take when their create-session request names none, and it cannot be updated in place. Any change to it replaces the resource, meaning Terraform destroys the existing one and creates a new one.

Plan for `deletion_protection` as well. That argument defaults to `true`, and while it is on, Terraform refuses to destroy or replace the agent. To go ahead with the role change, set `deletion_protection` to `false` and apply that change first, then change the ARN.